Helmet sizes keep vanishing from a ski-rental shop's booking records. Customers write "medium helmet, please", yet the JSON from Claude Opus 4.6 often holds only the date and boot size. The shop uses structured outputs, the Claude Platform feature that constrains a response to a JSON schema, and its schema lists the optional helmet field first.

On Claude 5.5 and earlier models, including Claude Opus 4.6, Claude writes properties in the order that the schema lists them, whether required or optional. It may skip an optional property, and once it has written a later one it can't go back, even if the input contains the value. An optional property that stays in the schema belongs after the required ones:

```json
{
  "type": "object",
  "properties": {
    "date": { "type": "string" },
    "boot_size": { "type": "string" },
    "helmet_size": { "type": "string" }
  },
  "required": ["date", "boot_size"],
  "additionalProperties": false
}
```